**My eval number looks amazing. Should I celebrate?**

*New to evals here! I ran the one for my Claude-powered app and the score is far better than I thought possible. Can I share it with the team?*

Cross-check it by hand first. Treat a number that seems too good to be true as a measurement bug until a manual check shows otherwise. A direct way to check is to recompute the score from the per-instance values in `results.jsonl` instead of trusting an aggregate field, since mixups like mean versus sum create convincing phantom wins. Also make the cross-check a standing step in your process. You want it to happen by routine, so that finding the bug doesn't depend on someone luckily noticing that the number looks odd.